To choose which model a hosted agent uses, write its system prompt, or give it tools and skills, a developer on Claude Managed Agents puts those settings together in one place. That bundle is kept in versions and can be used again for later runs instead of being rewritten each time. Claude Managed Agents calls it the agent config, one of the two configurations a developer provides, alongside the environment config for the sandbox.